# Reference: telling apart the signals around a Claude model switch

Several different signals appear near the turn where a Claude API conversation changes models while replaying `thinking` blocks. The prefix check, mentioned below, verifies that the conversation before a block is unchanged, and `prefix_mismatch_behavior` sets whether a failure returns a 400 (`"error"`) or drops the block (`"drop_block"`).

**A 400 whose text names a `thinking` field.** Request validation refused the `thinking` configuration for the target model. Block binding is not involved. Resend the same `messages` with a setting and message shapes that every model in the route accepts.

**A 400 on a Claude Sonnet 5.5 block.** With a separate prompt or tool set per model, this was observed on 2026-12-16 on the Claude API in `"error"` mode. It occurred on the switch from Sonnet 5.5 to Claude Opus 5.5, and on the return leg of Opus 5.5 to Sonnet 5.5 and back. `"drop_block"` mode dropped just the other model's blocks.

**`system_rerendered`, `tool_set_changed` or `tool_schema_changed` on a Claude Fable 5.1 turn.** A prompt or tool list was re-rendered and the change persisted past the switch. Typical causes are a fallback banner left in `system` and a prompt built from which model answered last. The report lands on the first Fable 5.1 turn after the change. On a downgrade, look backwards for the cause, because the older model's intervening turn shows only the model drop.

**`model_drops=N` or `model_drop_turns` from the migration probe.** These are per-turn and per-conversation counts of drops caused by routing to a model that cannot read the blocks. They are tallied separately from prefix breaks.

**`model_switch=A->B` from `prefix_diff.py`.** The `model` field changed between the two requests of the pair. The script does not treat this as a MISMATCH.